**A path check that never blocks on Windows**

Suppose a Claude Code `PreToolUse` hook is meant to block writes to paths containing `/src/`, yet on Windows those writes go through as though there were nothing to stop. The cause is the separator. Windows paths are sent with backslashes, as in the JSON value `"C:\\project\\src\\index.ts"`, so a pattern with forward slashes finds no match. Running the hook under Git Bash doesn't change this, although `$PWD` there has the form `/c/project`. The affected value is `tool_input.file_path`.